Volunteers at a city food bank say they have no idea what guidance Claude has been given in the donations channel on Slack. Their part-time developer has been copying text from several admin screens and pasting it together.

One call to the Claude Tag API replaces that work. The API is in beta and available to Claude Enterprise organizations only. With the Python SDK, he retrieves the channel by its `slch_` ID, asks for inherited values, and prints the result:

```python
import anthropic

client = anthropic.Anthropic()

channel = client.beta.organization.claude_tag.slack_channels.retrieve(
    "slch_011CZkZmRt4vNq8sHbYw2KdX",
    include_inherited=True,
)

print(channel.settings.instructions)
```

Claude Tag joins the instruction text from every level: the channel, its workspace, and the Slack defaults, which are organization-wide values set in claude.ai. The script needs an Enterprise Admin API key in `ANTHROPIC_API_KEY`, and the `read:claude_tag` scope is sufficient.